**Two workers, one refresh at a time**

Picture two background workers in an app that uses signing in with Claude (Beta Service), both holding the same stored credential for one person. The first refreshes and receives a replacement. The second then submits the old value, which has already stopped working because no grace period exists, and that submission might end the freshly issued tokens too. The app avoids this by running a single refresh at a time and always keeping the `refresh_token` from the latest response.